**I assumed `EnvironmentWorker` had a `run_one()` that grabs a single job and exits, but I can't find it. Did I miss an import?**

You didn't miss anything: `run_one()` does not exist on `EnvironmentWorker`, the SDK helper for self-hosted Claude Managed Agents workers. Claiming a work item from Anthropic's queue happens in one of two places, either `.run()`, the always-on loop that continues until cancelled, or the mid-level poller.

The method that deals with a single item is `.handle_item()` (also spelled `.handleItem()` or `.HandleItem()`, depending on the SDK language). It isn't a claim-and-run shortcut, though. It doesn't poll, and it expects the work item to have been claimed already.